**Q: We run three separate apps on our company's Zoom account. Each app gets its own API rate limit allowance, right?**

No. The "Rate Limiting Strategy" page in the Zoom plugin says that Zoom API rate limits are per-account, shared by all users and all apps on the account. Your three apps draw on one allowance, so heavy traffic from one of them reduces what remains for the other two.

That page is a concept document in the plugin's rest-api skill, found under `partner-built/zoom-plugin` in Anthropic's knowledge-work-plugins GitHub repository. It lists Zoom API rate limits by account plan and by endpoint category, and it describes strategies for handling those limits in production.